**Can I script Claude Code plugin changes without opening a session? And which scope gets hit if I don't specify one?**

Yes. Run `claude plugin install`, `claude plugin enable`, `claude plugin disable`, or `claude plugin uninstall` as ordinary terminal commands. They change the same settings as the `/plugin` panel.

Each command accepts `--scope` to target a single scope. The default when you omit it depends on the command:

- `enable` and `disable` act on the most specific scope whose settings already list the plugin.
- `install` and `uninstall` act on user scope.

Watch the difference when removing a plugin at project scope, because a bare `uninstall` targets user scope. Name the scope explicitly:

```bash
claude plugin uninstall formatter@your-org --scope project
```